A product designer suspects that the support inbox holds the best evidence of what users dislike, but no one has time to read thousands of conversations. He wonders whether the system answering those messages could also report on what is in them.

Chatbase found that it could by acting as its own first customer. Using its own platform, which is built with Claude, the team discovered that AI could handle routine inquiries and also surface insights about customer sentiment and product feedback. In Anthropic's case study, founder Yasser Elsaid said, "The AI can summarize exactly what customers want, what parts of the product they dislike, and how their sentiment changes over time." Those three outputs are what the designer was trying to extract by hand.